A warehouse inventory agent stopped partway through a task and has sat idle ever since. The developer had just told the agent about a new stock-count function but had not yet added the function to the program running in his sandbox.

This is expected in Claude Managed Agents (beta). A self-hosted sandbox worker answers only the tools registered with it. When a tool is declared on the agent and no worker or client serves it, the session pauses with the stop reason `requires_action`, and it remains paused until something posts the result.

The stock count is a custom tool, so the agent emitted `agent.custom_tool_use` and is waiting for a matching `user.custom_tool_result`. Something has to post that event to end the pause. To have the worker serve the tool, he registers the implementation through the `tools` factory of `EnvironmentWorker` (`ToolsFunc` in Go), under the same `name` as the declaration.